**Two kinds of error record in `drop_block_probe.py --json`**

`drop_block_probe.py --json` stores Claude API errors in two forms when it tests preserved thinking. A 400 from the conversation check, which compares a `thinking` block's `signature` with the history sent, is saved as a reconstruction of its fixed form: the block path, the fixed clause and the first-changed-message diagnostic. The server's own line is never saved. Any other error keeps only its type and field path, because validation messages can echo request values. The terminal still prints the complete text.